**Q: When does Claude Desktop send usage counts, where do they go, and are they anonymous?**

In a Claude Desktop third-party (Desktop 3P) deployment with usage analytics turned on, the app sends its counts to Anthropic every few minutes during use and again when it quits. Anthropic stores the counts for your organization.

The reports aren't anonymous: Anthropic ties each report to the user's Claude account. Administrators see usage member by member on the **Desktop usage** page. Usage analytics is off by default and starts after an Owner or Primary Owner turns on the **Report desktop usage to this organization** switch.